**When a dispatched command ends in an error result (Claude Agent SDK)**

A slash command sent through the Claude Agent SDK can stop with an error result, and no `success`, when it runs out of allowed turns. Guarding the `query()` loop handles this case, with `try`/`except` in Python or `try`/`catch` in TypeScript. The alternative is to allow enough turns for the command to finish its work. The limit involved is the option named `max_turns` in Python and `maxTurns` in TypeScript.

```python
import asyncio
from claude_agent_sdk import query, ClaudeAgentOptions


async def main():
    try:
        async for message in query(
            prompt="/code-review",
            options=ClaudeAgentOptions(max_turns=2),
        ):
            print(message)
    except Exception as error:
        print(f"Session ended with an error: {error}")


asyncio.run(main())
```